Someone who wants a Deprecated Model Context Protocol feature kept longer, retired sooner, or returned to Active status has to go through a SEP. Each of those moves changes an outcome the MCP project already committed to, which sets them apart from simply carrying out a removal on schedule, an action that needs no new proposal. The line between the two cases is drawn by SEP-2596 (created 2026-04-17), the Specification Feature Lifecycle and Deprecation Policy.